`--use-anthropic-git-proxy` makes a Claude Code self-hosted runner ask Anthropic to serve git for its sessions, and Anthropic decides session by session whether to do so. A session whose git Anthropic doesn't serve fails to start. To recognize this failure, read the runner's log and look for a git error naming an `api.anthropic.com` address that contains `/git_proxy/`. The flag belongs to self-hosted environments, a public beta on Team and Enterprise plans.